A computational biology student on a lab-provided container keeps rerunning the same Claude Code command to refresh the lab's plugin catalog. She assumes the connection is flaky and has even wrapped the command in a retry loop:

```shell
claude plugin marketplace update <name>
```

Each attempt ends with `Marketplace '<name>' is seed-managed (<dir>)`.

Retrying cannot help, because the refusal is deliberate. The catalog, which Claude Code calls a marketplace, was pre-populated by an operator through `CLAUDE_CODE_PLUGIN_SEED_DIR`. That makes it seed-managed, and a seed-managed marketplace is read-only to Claude Code, so the update command declines to change it.

She can drop the loop. If the lab's marketplace needs new content, the person who maintains the seed image is the one who can update it, so a message to that person is the fix.